While tidying channel memberships, an IT administrator at a university finds that Claude joined the admissions channel last week. Slack's audit log lists no inviter, and nobody recalls typing an invite.

This is how self-joins by the Claude app for Claude Tag look. Claude adds itself with its `channels:join` scope when a member selects **Add to channel** or **Approve and post**, when a member picks a channel in a suggestion message, or when an auto-join pattern (a channel-name rule set by a Claude organization Owner) matches. Slack's log records the join as the Claude app, with no inviter, and shows neither the member's selection nor the matched pattern.

Outside these paths, Claude does not join channels on its own. The administrator can conclude that a member selected one of those buttons or that a pattern matched the channel's name.